**I'm pretty new to Claude plugins, and a colleague mentioned UpHome Control. What do I actually get if I add it? Is it one tool or a bundle of things?**

It's a bundle of three parts. The first is the Uphome Control connector, which connects to `ai.up.homes`. Second comes a skill named `control`, a set of instructions on how to answer questions about UpHome projects, buildings, apartments, controllers, heating zones and meters using the connector, and on how to connect it. The third is the `/project-health` command, which produces a weekly health report for one UpHome project. The UpHome Control plugin as a whole is read-only and is for UpHome customers in the European Union.